`<summary></summary>` tags are what every default prompt for threshold compaction asks Claude to wrap its summary in. Threshold compaction is the beta Claude Messages API feature (edit `compact_20260112`, header `compact-2026-01-12`) that condenses older context at a token threshold. The default prompt's wording is not the same across models, but each version requests the information needed to carry on the task in a future context window. One of them says: "Write down anything that would be helpful, including the state, next steps, learnings etc."